While tracing when a regression first shipped, Lucía, a developer who builds on the Claude Agent SDK for Python, wants to search the project's git history for the points where release notes were recorded. She needs to know how such commits are worded.

The `generate-changelog` command in the anthropics/claude-agent-sdk-python repository prescribes the wording. The command is defined in `.claude/commands/generate-changelog.md`, and its last instruction tells Claude that, after updating CHANGELOG.md, it should commit the changes with this message:

```
docs: update changelog for v{new_version}
```

Here `{new_version}` stands for the version being released, placed directly after the letter `v`. The order is fixed: the edit to CHANGELOG.md comes first and the commit follows. Lucía can search commit messages for "docs: update changelog for v" to look for commits made according to that instruction.